An "entity transaction," as defined in section 10 of the GNU General Public License v3.0, is a transaction that transfers control of an organization or substantially all of its assets, subdivides an organization, or merges organizations. When such a transaction results in propagation of a covered work, each party to it who receives a copy also receives whatever licenses the predecessor in interest had or could give. That party also gains a right to possess the Corresponding Source (the License's term for the work's source code) if the predecessor has it or can get it with reasonable efforts. THIRD_PARTY_NOTICES.md in anthropics/skills reproduces this for FFmpeg 7.0.2.